**Someone told me that with Claude Code Action on AWS Bedrock I may need model access in more than one region. True?**

Yes, for certain models. The cloud providers documentation for Claude Code Action says that AWS Bedrock automatically uses cross-region inference profiles for certain models. When the model you pick is one of those, you need to request access to the Claude models in all regions that the inference profile uses, and that access has to be granted. Access in a single region is not enough for such a model if its profile spans several. The requirement applies only to cross-region inference profile models, so check whether your chosen model falls into that group before running the workflow.